Michael Webster, Principal Engineer at CircleCI, said of the company's autonomous agent: "We could not have built Chunk without the Claude Agent SDK." He explained that three years earlier, the work needed to support all the language variations, framework integrations and toolchain connections would have been prohibitive. Webster also said that Claude let CircleCI bring Chunk to market faster than it would have otherwise.